`sessions.events.stream()` and `sessions.events.list()` are the SDK methods for receiving a Claude Managed Agents session's events, and they are preferred over hand-rolled HTTP.

```
sessions.events.stream()   stream events
sessions.events.list()     list events
```

Raw HTTP carries a known trap in Python: `timeout=(c, r)` in `requests` and `httpx.Timeout(n)` reset on every byte, so they do not act as wall-clock caps and a trickling connection can block indefinitely.